Lucía is writing a runbook for the operations team of a furniture retailer that reaches Claude on Google Cloud (Anthropic managed). One entry needs a command that on-call staff can paste to see the same usage figures that feed an older in-house report.

That report uses the legacy Get Messages Usage Report endpoint, which returns Messages API usage in time buckets. The curl pattern on Google Cloud (Anthropic managed) is:

```bash
curl -G https://claude.googleapis.com/v1/projects/$ANTHROPIC_GOOGLE_CLOUD_PROJECT/locations/global/claudeOrganization/invoke/v1/organizations/usage_report/messages \
    -H 'anthropic-version: 2026-10-21' \
    -H "Authorization: Bearer $(gcloud auth application-default print-access-token)" \
    -d 'starting_at=2024-10-30T23:58:27.427722Z'
```

Her notes explain that the project goes in the path through `$ANTHROPIC_GOOGLE_CLOUD_PROJECT`, that `gcloud` supplies the bearer token, and that `starting_at` is the RFC 3339 timestamp to edit. She adds one warning: the endpoint is legacy, so anything newly built should call `GET /v1/organizations/analytics/usage` instead.